Designing a logging table is the week's job for a developer whose freight-quoting agent runs on Claude Managed Agents. She wants one row per finished model request, with a timestamp, a failure flag and identifiers, and she was about to generate those values herself.

The `span.model_request_end` event already supplies them next to its token counts:

```json
{
  "type": "span.model_request_end",
  "id": "sevt_456",
  "is_error": false,
  "model_request_start_id": "sevt_123",
  "model_usage": {
    "cache_creation_input_tokens": 0,
    "cache_read_input_tokens": 6656,
    "input_tokens": 3571,
    "output_tokens": 727
  },
  "processed_at": "2026-04-07T04:11:32.189Z"
}
```

Her columns map directly onto the payload. The `id` field identifies the event, `type` names its kind, and `processed_at` gives the timestamp. The `is_error` field is a boolean and fits the failure column. The `model_request_start_id` field holds an event ID such as `"sevt_123"`, so a text column suits it. Token counts come from `model_usage`.